`root-cause-capa`, the Claude for Manufacturing skill that investigates defects and drafts the 8D corrective action report, also updates the Quality page, called the Quality Register. When the `Artifact` or `ArtifactData` tools are unavailable, the investigation and the 8D are unaffected. The Quality page is offered in the conversation instead, showing only the current NCR (nonconformance report), along with the message "The Quality Register was not updated".